With programmatic access, the setup component (the `setup` binary) provisions credentials for an MCP tunnel on Claude Platform (research preview). It authenticates to the Tunnels API through Workload Identity Federation and fetches the tunnel token that the cloudflared connector uses. It then generates a CA and server certificate locally and registers the CA with Anthropic. Nobody copies a long-lived secret by hand. The mode requires a federation rule with the `workspace:manage_tunnels` scope.